**SDK toolsets for browser and computer use: the connecting layer only**

The browser and computer toolsets, beta features of Claude's Python and TypeScript SDKs, link Claude to a browser or desktop, run the checks you configure, and build each `tool_result`. Four pieces are absent from the package: a browser, a desktop, a ready-made driver (the code that operates the browser or desktop), and a URL policy (a check on `navigate` destinations). Filling those gaps falls to the developer, who can adopt a partner integration, implement a driver, and write a URL policy.